**Same files or changed files? Comparing two `errored` scans**

When a content scan in the Claude Platform Plugins API has `status` `errored`, its `reason` explains the error and is not a concern found in the files. Two reasons lead in different directions. Both are spelled with hyphens for requests that send the `ce-plugins-2026-09-01` beta.

| | `scan_invalid_archive` | `scan_unavailable` |
| --- | --- | --- |
| Meaning | The archive was refused or could not be processed. | The scan could not run, or its result is unavailable now. |
| First move | Change the files. | Read the version again after a few minutes. |
| Does a new scan of the same files help? | No | It is the next step once the scan is shown not to have run. |

For a refused archive, known causes include very repetitive content and two paths that differ only in letter case, Unicode normalization, or trailing dots and spaces. Renaming one file resolves a collision, and the changed files are stored as a new version.

For an unavailable result that stays the same on rereading, list the plugin's versions. A different result for this version is the one to act on. If some other scanned version does not read `scan_unavailable`, this scan could not run. If all of them read it, even `completed` scans may be hidden, so upload nothing and check again.

The API has no rescan request, and reads never trigger one. An organization-owned plugin in a `manual` marketplace gets a fresh scan when the same files are uploaded as a new version. The claude.ai retry, where offered, reaches only the waiting version, or the served one if none is waiting, never a pipeline's new build. Support is the route when neither is available.